Quotes for rooftop panels come from a solar installer's Go service, where code that Claude runs asks a pricing tool for each component. The developer has saved the container id from the response in a string variable and tries to assign it straight to `Container`. The types do not line up.

In the Anthropic Go SDK, `Container` on `anthropic.MessageNewParams` is a union. After programmatic tool calling on the Claude API (a custom tool with `AllowedCallers`, called from code execution) returns a pending `ToolUseBlock`, the id goes back through the union's `OfString` variant:

```go
id := response.Container.ID
next := anthropic.MessageNewParams{
    Model:     "claude-opus-5-6",
    MaxTokens: 16000,
    Container: anthropic.MessageCreateParamsContainerUnion{OfString: anthropic.String(id)},
    // Tools and Messages follow
}
```

Without the id, the API rejects the request. The new user message must also consist only of `tool_result` blocks. None of this needs a beta namespace or header.